**Q: Our research agent on the Claude API reads huge files, and the file contents sit in context for the rest of the run. The files aren't going anywhere. What's the best first move?**

Start with tool-result clearing. It drops old tool results from the context window while keeping the record that each call happened, and it suits large results that can be fetched again. Since your files stay available, clearing is lossless as long as the read tool can be called again.

The failure to watch for is the agent re-reading something that was just cleared. Tune the clearing settings `keep` and `trigger` against your own workload. One exception: if the agent must compare passages side by side and needs past results in full, skip clearing, because it would force redundant reads.